A list of named models in `fallbacks` makes server-side fallback costs easier to foresee. Each attempt is billed at the prices of the model that ran it, so spelling out the models shows in advance which prices can apply. The trade-off is upkeep, since keeping that list current becomes the developer's own job. Server-side fallback is a Claude API beta in which a refused request is retried on another model.